A list comprehension over `client.models.list()` filters Claude models by capability in the Anthropic Python SDK. The example below applies three conditions to Models API results. It requires that `capabilities` be present, since the field can be `None`. It requires support for adaptive thinking. Finally, it requires `max_input_tokens`, the context window, to be at least 200,000 tokens, with `or 0` standing in for an empty value.

```python
[m for m in client.models.list()
 if m.capabilities and m.capabilities.thinking.types.adaptive.supported
 and (m.max_input_tokens or 0) >= 200_000]
```